**Q: Hi! I'm pretty new to the Model Context Protocol. I've built one small server and would love to meet the people shaping the protocol. Is there some kind of committee I can join, and where do I look?**

What you're looking for is called a Working Group (WG) or an Interest Group (IG), and joining one is among the recognized ways to get involved in the Model Context Protocol (MCP). Begin in two places: the Working and Interest Groups page in the MCP documentation, and the MCP community channels.

To pick a group, match it to your interests. In the roadmap last updated 2026-11-16, the SDK WG handles work on SDK developer experience, the File Uploads WG continues on scoped file operations, and the Core Primitives WG, which is forming during the roadmap period, takes on tool result shape and progressive discovery.